# Spot the Mistake: Four Tracing Claims About Calling Claude from TypeScript

Each statement below about OpenTelemetry and the Claude API is wrong. The correction follows it.

**"The conversation ID is a field next to `model` and `messages`."** In the Anthropic TypeScript SDK (`@anthropic-ai/sdk`) it is a request option, passed as a separate second argument:

```typescript
await client.messages.create(
  { model: "claude-opus-5-6", max_tokens: 1024, messages: [{ role: "user", content: "Hello, Claude" }] },
  { openTelemetry: { conversationId: "conv_42" } },
);
```

**"A client can only use the global tracer provider."** A tracer provider is what produces spans, the timed records that make up a trace. The constructor accepts a specific one, along with a content mode:

```typescript
const client = new Anthropic({
  openTelemetry: { tracerProvider: provider, traces: { contentMode: "content" } },
});
```

**"Claude API spans can't join a trace that my service started."** They join it when the SDK call runs inside a span of yours, giving the order: your span, SDK span, API span. Here `trace` comes from `@opentelemetry/api`, the call goes through the beta sessions interface, `session` is an existing session, and the span is closed in `finally`:

```typescript
const tracer = trace.getTracer("my-service");

await tracer.startActiveSpan("summarize_issues", async (span) => {
  try {
    await client.beta.sessions.events.send(session.id, {
      events: [{ type: "user.message", content: [{ type: "text", text: "Summarize the open issues" }] }],
    });
  } finally {
    span.end();
  }
});
```

**"Linking traces requires the SDK."** Raw HTTP code or a different client can link them too, by injecting the active span's trace context into the request headers with `@opentelemetry/core` and `@opentelemetry/api`:

```typescript
new W3CTraceContextPropagator().inject(context.active(), headers, defaultTextMapSetter);
```